**Q: I cleared out some Claude Code folders and now the `/plugin` panel says my plugin is "not cached at" some path. What does that mean?**

The line `Plugin "<name>" not cached at <path>`, listed in the **Errors** tab of the `/plugin` panel, means Claude Code found no usable copy of that plugin. Clearing the plugin cache is one way to cause it, and that fits what you did.

The Claude Code version matters as well. Before v2.1.323, the same line could also show up for a plugin you never installed, one that only a repository's settings enabled. On those older versions the message doesn't necessarily mean anything was deleted. In both cases the fix is to install the plugin from your shell with `claude plugin install` and then run `/reload-plugins` in your session.